A Teams chat search that came back with a message and a consent link pointed to a missing permission in third-party deployments on Claude Desktop v2.26454.0 (2026-10-06). Administrators fixed it by first granting admin consent in Entra, next setting the Microsoft 365 connector's Access (`scope`) to all its existing permissions with the new one added, and finally asking users to reconnect. The permission that this release began to require was `ChannelMessage.Read.All`.